**Q: What timeout and retry policy did Anthropic's client use for cache keep-alives on Claude Fable 5.2, and did that choice show up in the bill?**

The client waited 30 seconds for each keep-alive request, a `max_tokens: 0` resend of the unchanged prefix that refreshes the 5-minute prompt cache, and it did not retry. It gave up on 3 of 886 requests, all in the schedule with 45-minute pauses, and two sessions were hit.

The effect was visible. Without those two sessions, the keep-alive setting averaged $0.65 USD per 5-issue triage session. Including them raised the mean to $0.73 USD, which is $0.20 USD more than the 1-hour cache cost on that schedule.